A successful Claude API response does not prove that a tool's sample inputs conform to its schema. An invalid sample normally produces a 400, yet some get through; a schema containing `pattern`, for instance, may go unchecked. For that reason, run your own validation, testing every object in the tool's `input_examples` array against its `input_schema` before sending the definition.